Brex, a financial platform, uses Claude to power its AI anomaly detection. According to Anthropic's October 30, 2025 article "Building AI agents for financial services", the system reviews 100% of transactions. It supports financial professionals by proactively grouping related expenses, flagging policy concerns, and providing explanations that come with recommended actions.